**Continuing work on a regressed prompt in Managed Agents**

Suppose a product manager's new routing prompt regressed and production went back to the first version, but she still wants to refine her change. She has lost nothing, and production can stay pinned to v1 while she works. She may also send a small share of sessions to the newer prompt as a canary. Both options exist because Managed Agents keeps agent versions on the server, where a rolled-back version such as v2 continues to exist.